**`/v1/tunnels`: the route for new MCP tunnel integrations**

`/v1/tunnels` on the Claude API is where new MCP tunnel integrations should be built. It supersedes the deprecated Admin API endpoint `GET /v1/organizations/tunnels/{tunnel_id}/certificates` (List Tunnel Certificates), which will be removed after a migration window. Requests to `/v1/tunnels` use a beta header and a WIF token that carries the `workspace:manage_tunnels` scope. The header is:

```
anthropic-beta: mcp-tunnels-2026-06-22
```